A contractor documenting the event pipeline for a ski resort's guest-services agent has to list the exact fields that appear when a request is declined. She searched the Messages section of the Claude API reference and found `refusal_stop_details`, but the resort's agent runs on Claude Managed Agents, and she isn't sure that this schema applies.

The Managed Agents schemas are listed elsewhere, in the Claude API reference for `beta/sessions/events`. There are two of them: `beta_managed_agents_session_refusal` and `beta_managed_agents_session_refusal_stop_details`. Her field list should be taken from those entries.

Her notes can also record the behavior around them. A refusal finishes the turn, the session goes idle, and a `session.status_idle` event reports it. The turn is refused when `stop_reason.type` or `stop_details.type` is `refusal`, with one alone being enough, and `stop_details` is `null` for turns that weren't refused.